# Troubleshooting: Claude Platform on AWS in the Enterprise Admin Console

These entries apply to Claude Desktop on 3P when its Claude Platform on AWS connection is managed in the Enterprise Admin Console.

**Where does the connection go?** It goes in the console rather than in a file exported from the app. On claude.ai, switch to the deployment's organization and open **Organization settings > Desktop 3P > Connection**. Select **Claude Platform on AWS** under **Inference provider**, supply **Workspace region**, **Workspace ID** and the credential fields, and click **Save changes**.

**You have only an API key.** The console doesn't store API keys. Set **Credential kind** to **Interactive sign-in** for AWS sign-in, **Cloud vendor profile** for an AWS profile, or **Helper script**.

**The Models settings are empty.** A change of provider clears them, whichever credential kind you use. Enter the settings you still want again, and update any permission policy that selects models. At least one full model ID, such as `claude-sonnet-5-5`, is required unless the connection uses a helper script.

**Claude Code won't start outside Claude Desktop.** It doesn't use this connection. It relies on the provider and credentials that the computer sets, and it doesn't start if no provider is set there.

**The Claude for Microsoft 365 add-in doesn't connect.** The add-in can't use this connection. Check whether your organization manages either product from the console before you save the provider.

**Devices can't use the connection.** Recheck the preparation steps. Every device must run Claude Desktop 19.9903.0 or later, and network access from the devices must be allowed. The connection should also be tested in the app on a device outside the console's management.